**Too much in a round, or too little**

A round of tuning a Claude-powered app against an eval should yield a result that can be interpreted, and sizing can spoil that from either side. Pack in unrelated edits and the outcome cannot be attributed, which leaves no clear part to credit or to roll back. That error is called untracked bundling. Go so small that even the best possible gain is within measurement noise, and luck mostly decides the edit's fate. Edits of that kind are known as changes too small to see.